The lead-triage skill in Anthropic's Small Business plugin tells Claude never to present ladder order as a score. The ladder is the sequence of HubSpot fields the skill sorts by when composite scores come out flat. A list built this way is labeled "ordered by CRM signal", and its numeric score column is dropped entirely. The skill's stated reason is to keep the owner from reading precision that does not exist.